**We have lots of Amplitude projects. With Claude Tag signed in to Amplitude, how do I keep it to just two of them, and how will I tell what Claude did?**

A dedicated Amplitude user handles both. On the **Sign in to Amplitude as Claude** route of Claude Tag's Amplitude connector, Claude acts as whichever Amplitude user completed the sign-in. Create a user just for the connector, add it to your two projects only, and Claude is confined to those projects. Since the account exists only for the connector, Claude's activity in Amplitude traces back to that one account instead of mixing with a person's own work. Give the user the narrowest role the channels need in each project, such as Viewer.